# Questions and answers on the Claude API beta reference

**Which endpoint produces a model reply, and which one measures a Message?**
`POST /v1/messages` takes a structured list of input messages with text and/or image content, and the model generates the next message in the conversation. `POST /v1/messages/count_tokens` counts the number of tokens in a Message.

**Do developers with self-hosted sandbox environments have to call the poll, ack and heartbeat endpoints?**
No. The pre-built environment worker provided in the SDKs and CLI calls them automatically as it orchestrates sessions with those environments. The three are Poll for Work (`GET /v1/environments/{environment_id}/work/poll`), Acknowledge Work (`POST /v1/environments/{environment_id}/work/{work_id}/ack`) and Record Heartbeat (`POST /v1/environments/{environment_id}/work/{work_id}/heartbeat`).

**What does `storage_in_use` mean?**
It is an error code with HTTP status 409, returned when the bucket is already in use or was in use recently. The fix is to name a different bucket. Its details object, `BetaStorageInUseErrorDetails`, carries `error_code: "storage_in_use"`.

**Which error reports a conflict over a Google Cloud project's data controls?**
That is `gcp_project_controlled_by_another_organization`, which also has status 409. It covers two cases: another organization has data controls turned on for the project, or that organization turned them off recently. How long to wait is stated in the error message. The details object is named `BetaGCPProjectControlledByAnotherOrganizationErrorDetails`.